# Review: a Claude Desktop profile for leaving the Enterprise Admin Console

An administrator wants to move a Claude Desktop fleet from the Enterprise Admin Console back to MDM delivery. A few devices already left the console while running a release older than 2.37337.0, and an app update is planned. The draft takes the managed profile that the fleet used before and adds one key:

```text
deploymentMode = 3p
```

**Comment 1: a key is missing.** Returning to MDM or bootstrap delivery takes the earlier profile with `deploymentMode` set to `3p` and `disableDeploymentModeChooser` set to `true`. With both set, devices return to the profile's configuration at the app's next launch.

**Comment 2: ship the profile before the update.** The devices that left on an earlier release aren't exempt from going back. If their profile lacks a key that restricts the deployment mode, they go back to the console's configuration once they run 2.37337.0 or later. Add `disableDeploymentModeChooser` before devices update. If a device receives the key late, the key takes effect at that device's next launch.

**Comment 3: users can't see their recent conversations.** Conversations made under the console's configuration won't appear in the app's history under this profile, although they remain on the device. To let users import them, set `claudeAiImport` with `enabled` set to `true`.

The revised additions to the earlier profile, listed as keys and values:

```text
deploymentMode = 3p
disableDeploymentModeChooser = true
claudeAiImport: enabled = true
```